An insider threat program for AI models is what Uber's Chief Information Security Officer, Philip Martin, argued for in an interview Anthropic published on October 13, 2026. Every company already runs such a program for its people, he said, accepting sometimes onerous data retention and monitoring because humans occasionally act outside the bounds of their role. Martin holds that frontier models introduce the same risk, since they may be directed to act outside expected constraints. He said the equivalent program for models will be essential to rolling these systems out safely and securely.